Security reviewer Arjun is testing a sandbox and sends a request to one server while labelling it with another server's name. He wants such mismatched requests rejected before the team's own filtering code sees them.

In Anthropic's Sandbox Runtime (srt), the setting for this is `network.requireHostMatch`. It compares the host and port a request is sent to with three places where a request names its destination: the Host header, the TLS server name and the absolute-form authority. If one of them does not name that host and port, the proxy answers 421. The check happens before `filterRequest`, the callback that library consumers set to judge requests, is asked. Refusals are recorded as violations, so Arjun's test leaves a record. Like srt's other request-rewriting options, it is read when the proxy starts and `updateConfig` does not change it.